A DevOps engineer clones a fresh repository and tries to hand Claude Code a background session there, but nothing starts:

```text
Workspace not trusted. Run `claude` in /path/to/project once and accept the trust prompt, then retry.
```

Claude Code needs a directory to be trusted before a background session runs in it, and it asks through the workspace trust dialog. This error means the session was started or restarted in a directory he hasn't trusted, and that dialog had no way to appear and ask him. So Claude Code did not start the session.

He fixes it by going to the directory the message names and running Claude Code there once:

```bash
claude
```

After accepting the trust dialog, he runs his original command again.